**Threshold compaction, context editing, and the prefix check**

Compaction at a token threshold and context editing never count as changes for the prefix check, the test that Claude models with preserved thinking, such as Claude Opus 5.6, apply to the content before resent thinking blocks. Both features alter only what Claude reads, while the check compares what the developer sent to the Claude API. On-demand compaction is a different case: it has its own conditions for kept thinking to stay valid.